The advisor tool (beta) must name a supported advisor model when used in a Messages API request to Claude Opus 5.6. The API rejects Sonnet models, Haiku models, and Opus models before Claude Opus 5 in that role. Every supported advisor returns its advice encrypted. Code migrating from Claude Opus 4.8, 4.7, or 4.6, or from Claude Sonnet 5, needs an update if it reads the advice text.